**Beat/miss framing in the S&P Global equity research tear sheet**

Beat/miss framing compares a company's headline earnings result with consensus estimates, using the pattern "Revenue of $X beat/missed consensus of $Y by Z%." The S&P Global tear-sheet skill applies it in the equity research template only when consensus data for the reported period is available from the tools. Without that data, Claude is told to describe results in absolute terms and growth rates only, and not to fabricate consensus figures.